# Design note: what the Claude apps gateway records about spend, and for how long

The `admin` block of a Claude apps gateway's `gateway.yaml` has three retention fields, one for each kind of row, and their defaults differ.

| Field | Rows | Default |
| - | - | - |
| `audit_retention_days` | `admin_audit` | `365` |
| `spend_retention_months` | `spend` counters | `13` |
| `identity_retention_days` | `principal_emails` | `90` |

**Spend counters.** Rows older than the setting are swept. Thirteen months holds a full year plus the current partial month, which supports year-over-year reporting.

**Identity rows.** Each `principal_emails` row holds a developer's email, display name, and groups, which is personally identifiable information (PII). The setting is a last-seen time to live, counted from when the developer was last seen. It is deliberately shorter than spend retention, so a deprovisioned identity ages out while its spend counters remain.

**Audit rows.** Older `admin_audit` rows are swept after 365 days by default. How a human admin appears in them depends on `admin_groups`, a list of identity provider (IdP) group names. A gateway JWT whose `groups` claim includes a listed group has full read and write admin access without an API key and audits as `oidc:<sub>`. That path is meant for people, and machines should use API keys. An empty entry in `admin_groups` stops the gateway at boot.

**Spend by group.** A separate optional field, `billing_group_tag`, turns on logging spend by group. It takes a short label and requires v2.1.327 or later.

The block below writes out the three defaults and adds both other fields:

```yaml
admin:
  admin_groups: [platform-finops]
  audit_retention_days: 365
  spend_retention_months: 13
  identity_retention_days: 90
  billing_group_tag: team
```